**Decision guide: choosing an activity type in the Claude Compliance API feed**

GET `/v1/compliance/activities` accepts `activity_types[]` to filter by type, and that parameter cannot be combined with `exclude_activity_types[]`. The four questions below each map to one type.

**Did a repository's branch or scanned directories change in Claude Security?** Choose `claude_security_scan_project_asset_updated`. It covers changes to a repository's scan settings within a scan project. You can rely on `actor`, `asset_id`, `workspace_id` and `scan_project_id` ("spj_...") being present.

**Who became the owner of a Claude Security scan project?** Choose `claude_security_scan_project_ownership_transferred`, which is recorded when ownership passes to a member of the organization. The required `new_owner_id` ("user_...") gives the answer, and `actor`, `scan_project_id` and `workspace_id` are required too.

**Why does a member have a skill turned on that they never enabled?** Choose `claude_skill_auto_enabled`. It is recorded when a skill is turned on for a member automatically, and `user_id` names that member. The required `trigger` is "share" when another member shared an eligible skill with them, directly or through a group. Otherwise it is "unspecified".

**Did a member deliberately take a skill's files onto their device?** Choose `claude_skill_downloaded`. It captures the Download action in Claude, one file saved from the skill viewer, and an install that the member asked a Claude app to perform. It cannot tell you who looked at a skill, because viewing in the app is not recorded. Background syncs to the Claude apps and reads by services acting for the member are excluded as well.